Selection and matching is a process that host organizations go through in Claude Corps Cohort 2. In the course of it, an organization meets fellows and is matched with them. The webinar "Claude Corps Cohort 2: How to Become a Host Organization", from Anthropic, CodePath and Social Finance, lists this as one of its topics and explains both how the decisions are made and when they are made.